On timing, the review-reputation skill in Anthropic's Small Business plugin advises responding to negative reviews within a couple of days. Its response-patterns reference argues that the delay changes how identical wording is received: "A complaint answered promptly reads as a business paying attention; the same words a month later read as damage control." The couple-of-days window is stated for negative reviews specifically.